**Q: I'd rather not hand-write a `.mobileconfig` for our Claude for Government Macs. Can Claude Desktop generate one that I upload as is?**

It can generate one, but treat the file as a starting point. On a test machine, open the configuration window (**Developer** menu, then **Configure Third-Party Inference**, after enabling developer mode) and use its **Export** menu. Before exporting, make sure **Trust bootstrap-delivered settings** in the **Source** section is off so the file does not carry it. Then make two checks before uploading. First, confirm that the file sets `bootstrapUrl`, `disableDeploymentModeChooser`, and `deploymentMode`. Second, look at `PayloadScope` and change it to `System` if it says `User`, since the profile should be installed for the whole computer.